# How to report a model-scope audit with audit-xls

The audit-xls skill, part of the earnings-reviewer plugin in Anthropic's anthropics/financial-services repository, audits a spreadsheet at one of three scopes: **selection** (the selected range), **sheet** (the active sheet) or **model** (the whole workbook, including financial-model integrity checks). These steps follow what it tells Claude to do when reporting at model scope.

**1. Start with the summary line.** Model scope calls for one line placed ahead of the table, in this template:

```
Model type: [DCF/LBO/3-stmt/...] — Overall: [Clean / Minor Issues / Major Issues] — [N] critical, [N] warnings, [N] info
```

The line names the kind of model, such as a discounted cash flow (DCF), leveraged buyout (LBO) or 3-statement model. It then gives one of three overall ratings and counts the findings at each severity.

**2. List the findings in a table.** The columns run in this order: #, Sheet, Cell/Range, Severity, Category, Issue and Suggested Fix.

**3. Disclose what the formulas can't show.** If the workbook uses VBA macros, Claude is to note any macro-driven calculations that can't be audited from formulas alone.

**4. Leave the workbook as it is.** The instruction reads: "Don't change anything without asking — report first, fix on request." A remedy goes in the Suggested Fix column, and Claude applies it only when the user asks for it.